**Q: My employer wants me to become a maintainer on one of the MCP SDKs so we have a voice there. What does it take?**

One requirement bears directly on that plan: a Model Context Protocol Maintainer has to put the project ahead of any employer's interests. The role is stewardship of a named area, such as an SDK, a tool, a docs area or a group. To qualify you need at least six months as a Member with sustained contributions, plus leadership or ownership of something concrete, which can also be a significant initiative. You must know the roadmap, the design principles and how your area is used in practice, and you must have finished security and governance onboarding. Six months is a minimum, and advancement is discretionary.